**Verifying factual rubric criteria**

A factual rubric criterion is a grading rule that asserts something checkable, such as "the API returns field X." In an eval of a Claude-powered app, any such criterion should be verified against documentation or code before it is baked into the rubric. The reason is that rubrics are as prone to hallucination, meaning plausible but false statements, as any other generated text.